`/status [audience]` and `/client-letter [type]` are student commands in the legal-clinic plugin of Anthropic's anthropics/claude-for-legal repository, built for law school clinics. `/status [audience]` is used to update someone on a case and produces a summary tailored to the client, the professor or the court. `/client-letter [type]` is used for routine correspondence and works from templates, covering appointment confirmations, document requests and status updates.